Agents will take on infrastructure, deployment, testing, and support triage in addition to code authoring, according to a forecast quoted in Anthropic's Deepgram case study. The prediction carried a condition: "humans in the loop to defend product integrity as non-negotiable." It came from Kris Efland, who as Deepgram's VP of Engineering spoke about the voice AI company's move to Claude.